A developer who wants help designing and building an MCP server that works seamlessly with Claude can find skills for that job in Anthropic's plugin repository on GitHub, `anthropics/claude-plugins-official`. The skills are grouped into one plugin, stored under the `plugins` folder alongside the other plugins Anthropic maintains itself. Its name is `mcp-server-dev`.